**Q: What can I look up with the Ex Parte connector in Claude? Only cases?**

Cases are one part of it. The Ex Parte connector, which works with an Ex Parte Enterprise account, lets you find U.S. patent-litigation cases, patents and reexaminations from within Claude. It also covers the people and organizations involved: you can explore parties, attorneys, law firms and judges. Case dockets can be inspected as well. A researcher might find a case, look through its docket, and then explore the judge or a law firm. MCP has to be enabled for the account, and record permissions and document availability apply.